To fetch a Claude API federation issuer from a shell, first put an `org:admin`-scoped OAuth access token, not an Admin API key, in the variable used for the bearer value, and put the issuer's `fdis_...` ID in `FEDERATION_ISSUER_ID`. Then run:

```bash
curl https://api.anthropic.com/v1/organizations/federation_issuers/$FEDERATION_ISSUER_ID \
    -H 'anthropic-version: 2026-10-21' \
    -H "Authorization: Bearer $ANTHROPIC_API_KEY"
```

The response describes one registered external OIDC identity provider. This curl command calls the beta endpoint Get Federation Issuer.